Claude Desktop comes in different downloads depending on the operating system and processor. The macOS download is a universal build that covers both Intel and Apple Silicon Macs. The standard Windows download supports x64 processors, and it also supports ARM64 when the machine runs Windows 11. One combination falls outside that standard package: Windows 10 on an ARM64 processor, which requires the separate ARM64 installer.